**Claude insists a document doesn't exist. I know it does. What should I check?**

Work through these checks for the Microsoft 365 connector. First, confirm that you can open the document directly in Microsoft 365, since Claude only reaches what you can see. Next, make sure it lives in SharePoint or OneDrive and isn't stored only on your own machine. If it was uploaded recently, give it time, because new files may take a while to become searchable. Then ask Claude to search by the exact file name or by keywords unique to that document.

With a work or school account, naming the SharePoint site or library in your prompt can help. On Enterprise plans, your organization may also block the document's sensitivity label, which can keep it out of results.